Shareholder meeting season is coming, and a portfolio manager wants to look harder at who runs her largest holdings, how those executives are paid, and what is up for a vote. Her question is whether any research plugin she can add to Claude touches these subjects.

The Pinegap plugin for Claude, from an AI-powered equity research platform, includes five tools named for governance and management topics. Two carry the word proxy: proxy-review and proxy-voting. A third is red-flag-governance. The remaining two are named for the people in charge and their pay: executive-bios and management-compensation-drivers. These five sit among the 18 tools on Pinegap's Claude marketplace listing, next to others such as company-profile and earnings-price-reactions. Portfolio managers are among the users the listing names, and she can add the plugin from claude.com/marketplace/plugins/pinegap.